Exploring data, writing and running SQL++ queries, optimizing queries and GSI indexes, and designing data models are the tasks that one Claude marketplace listing promises against a live Couchbase cluster. By that listing's account, the work draws on the user's real cluster, and the Couchbase MCP server supplies the grounding. These capabilities belong to the Couchbase plugin for Claude.